**A tool call in a chat wrote a temporary file, but neither file array mentions it. Did my export drop something?**

Probably not. When a claude.ai chat continues in a session in the cloud, some files stay in that session because Claude never gives them to the user. Intermediate files written by a script are a typical case. The Compliance API's Get chat messages leaves them out of both `files` and `generated_files`, and no endpoint downloads them.

Claude's work in the session does appear in each message's `content`, as `tool_use` blocks with the tool's `name` and `input` and `tool_result` blocks with its output. Files that Claude did hand to the user from the session can appear in `files` on an assistant message. These endpoints are limited to Claude Enterprise organizations.